**Q: I want the long prompt cache for my main Claude Agent SDK conversation but the short one for subagents. Can those be set independently?**

They can, in both Claude Code and the Agent SDK. For the main conversation, use the `CLAUDE_CODE_PROMPT_CACHE_TTL` environment variable or the `promptCacheTtl` setting. For everything else, including subagents, use the `CLAUDE_CODE_SUBAGENT_PROMPT_CACHE_TTL` environment variable or the `subagentPromptCacheTtl` setting. Each control takes `5m` or `1h`. Your setup would be:

```bash
export CLAUDE_CODE_PROMPT_CACHE_TTL=1h
export CLAUDE_CODE_SUBAGENT_PROMPT_CACHE_TTL=5m
```

All four controls take precedence over `ENABLE_PROMPT_CACHING_1H`, which asks for one hour on every request in both buckets. One-hour cache writes are billed at a higher rate than 5-minute writes.